A university librarian's assistant is writing a tool that lists catalogue entries. The collection is large, so he wants callers to fetch it in modest batches and to be able to skip past entries they have already seen.

For MCP tools that list resources, the Python MCP Server Implementation Guide in Anthropic's mcp-builder skill (anthropics/skills repository) shows a pagination input built with Pydantic, the library used to validate tool input:

```python
class ListInput(BaseModel):
    limit: Optional[int] = Field(default=20, description="Maximum results to return", ge=1, le=100)
    offset: Optional[int] = Field(default=0, description="Number of results to skip for pagination", ge=0)
```

`limit` is the maximum number of results to return. It defaults to 20 and must be between 1 and 100. `offset` is the number of results to skip. It defaults to 0 and cannot be negative. A caller who has read the first 20 entries passes an `offset` of 20.